**When the Claude Java SDK can't turn a structured outputs response into my class, what's in the error? I was planning to just log it.**

The error message contains the JSON response itself. If something goes wrong while the Claude Java SDK converts the JSON into an instance of your Java class, it includes that JSON in the message to help you diagnose the failure.

This matters for your logging plan, because writing out the error message also writes out the response content. If the JSON response might hold sensitive information, you have two options: avoid logging it directly, or make sure any sensitive details are redacted from the error message first.